**How do I stop Manual mode from sending review requests through our gateway?**

Turn off **Server-side Auto mode checks** by setting `inferenceGatewayAutoModeServerChecks` to `false`, then have each user quit and reopen Claude Desktop so the change applies. In Claude Desktop 19.28495.1 or later, this ends the requests in which Claude tab sessions in **Manual** mode ask the model provider behind your LLM gateway to review actions. Setting `autoModeEnabled` to `false` won't do it. The trade-off is that shell commands in **Manual** mode go back to how earlier versions handled them: no review and, by default, no approval prompt. The setting also affects Auto mode, where users can see approval requests and refusals on devices that have it off.